**Q: A new model just topped the leaderboards. Can't I take those scores as proof it'll be better for my research?**

Public scores say little about your own work, as the Claude Academy course AI Fluency for Scientists (beta) points out, and new models come out often. The course's final part, "Set benchmarks for the progress that matters to you," teaches a repeatable way to measure whether AI is improving at the tasks you care about. You build a personal five-task benchmark, so when a model is released you can tell in minutes whether it is better at your work. You also decide in advance what you will do when it is.